Six hours into an outage, a Python incident-response bot on `claude-sonnet-4-6` gets a condensed account of the investigation from the API. The on-call team wants later requests to build on that account alone.

Message threads (beta, header `message-threads-2026-08-12`) are append-only, so a summary needs a new thread. With compaction at a token threshold, offered for threads on the Claude API, Claude Platform on AWS, and Claude in Microsoft Foundry, the SDK thread helper would otherwise replay everything. The bot does this instead:

1. Confirm that the `compaction` block's `content` is not `null`.
2. Take `thread.params` and set `messages` to an `assistant` message that contains only the block.
3. Start a new thread from those params.

If `stop_reason` is `"refusal"`, the helper has taken back the messages given to that call, so the bot includes them in its next request.